**Workato's specialized MCP servers**

Workato found one approach particularly effective: creating specialized MCP servers, the connections that give Claude access to business data, for specific business functions or roles. Its example is a Customer Success MCP server that efficiently accesses four linked applications. Anthropic's case study says this design maximizes Claude's performance while minimizing token usage, in place of overwhelming the context window with multiple application-specific integrations. No Claude version is specified for that claim.